**What exactly goes into the Restricted profile for Claude Desktop on 3P?**

The Restricted security profile for Claude Desktop on third-party (3P), an example for regulated environments, sets these keys:

| Key | Value |
| - | - |
| `deploymentOrganizationUuid` | `<your-org-uuid>` |
| `deploymentMode` | `3p` |
| `disableDeploymentModeChooser` | `true` |
| `disableNonessentialTelemetry` | `true` |
| `disableNonessentialServices` | `true` |
| `isLocalDevMcpEnabled` | `false` |
| `isDesktopExtensionEnabled` | `false` |
| `allowedWorkspaceFolders` | `[{"path":"~/Documents/Claude"},{"path":"~/Claude/Projects"}]` |
| `allowedEgressHosts` | `["*.example.corp"]` |
| `otlpEndpoint` | `<your-collector>` |

Put in your organization's UUID and OTLP collector, adjust the remaining values for your environment, and add your cloud's inference-provider keys. On a Claude apps gateway, and before Claude Desktop 19.28495.0, write `allowedEgressHosts` as `coworkEgressAllowedHosts`.